Where does the `whsec_` secret go once you have copied it from the Console after creating a Claude Managed Agents webhook endpoint? It goes into the environment of the process that handles deliveries. A plain Python client such as `client = anthropic.Anthropic()` then has what `client.beta.webhooks.unwrap()` needs to verify signatures, with no secret written into the code. The variable the SDK reads is `ANTHROPIC_WEBHOOK_SIGNING_KEY`.